**Design review: comments on a proposed Claude geo routing plan**

The proposal under review concerns `inference_geo`, the setting that tells Claude to run inference in the US only (`"us"`) or in any available geography (`"global"`). The reviewer's comments follow each claim.

*Claim: "We need separate batches for each geo."* They aren't required. The Claude Batch API supports `inference_geo`, and every request within a batch may carry a value of its own.

*Claim: "Sending half the traffic to each geo doubles our rate limit."* It doesn't, since all geos share the same rate limits. The plan also can't rely on a third inference geo, because only `"us"` and `"global"` exist today, and workspace geo (where data is stored at rest) offers only `"us"`.

*Claim: "Agents avoid the surcharge."* In Claude Managed Agents, pinning `inference_geo` to `"us"` in an agent's model configuration prices the model requests of that agent's sessions at 1.1x the standard rate.

*Claim: "The 1.1x figure holds on every cloud."* It holds for Claude 4.6 and later models on the first-party Claude API, Claude Platform on AWS, and Claude Models on Google Cloud (Anthropic managed). Claude in Microsoft Foundry applies it to deployments hosted on Azure with the US Data Zone Standard type. Amazon Bedrock and Claude Models on Google Cloud (Google managed) are partner-operated and set regional prices of their own.

*Claim: "We'll turn on the organization-wide opt-out."* That legacy setting has been replaced. Use the per-request parameter, or enforce policy across a workspace's keys with `allowed_inference_geos` and `default_inference_geo` in the Claude Console.